An agency's finance lead asks designers and developers to note in a spreadsheet which client each Claude conversation was for. Much of that work happens in one-off chats and in coding sessions on remote machines, so the spreadsheet is always incomplete.

In a third-party (3P) deployment of Claude Desktop, the setting that fits is `usageTags`, which is in beta. Version 19.28495.1 (2026-12-15) changed it in three ways:

- With `chatsAndSessions`, people could tag chats and Code sessions outside projects.
- With `header`, a tag also went to the organization's model provider as a request header.
- Tags began working in SSH and WSL sessions too.

The administrator uses `chatsAndSessions` so that staff can tag work that belongs to no project, and `header` if the model provider should receive the tag with requests. Developers on SSH hosts or in WSL can tag their sessions as well.